Automation tasks made up 79% of Claude Code conversations, according to Anthropic's research on software development impact. The interpretation that this share shows productivity gains reaching well past simple code completion belongs to Kashyap Coimbatore Murali. He cites the number in the executive summary of "A quickstart to measuring the return on your Claude Code investment", his guide in the anthropics/claude-code-monitoring-guide repository on GitHub.